**The EFS account list for domain-restricted sharing**

The account list for Enterprise Frontier Safeguards (EFS, in beta) customer-owned storage on Google Cloud has eight entries. You allow them when domain-restricted sharing, which limits IAM grants to your organization's members, is on. Seven are Anthropic's. The last is your project's own Cloud Storage service agent, which uses the bucket's key, so replace `123456789012` with your project's number.

```text
anthropic-efs-ingest@anthropic-storage-us.iam.gserviceaccount.com
anthropic-efs-read@anthropic-storage-us.iam.gserviceaccount.com
anthropic-efs-maintenance@anthropic-storage-us.iam.gserviceaccount.com
anthropic-efs-media-erasure@anthropic-storage-us.iam.gserviceaccount.com
anthropic-efs-verify@anthropic-storage-us.iam.gserviceaccount.com
anthropic-efs-transcripts@anthropic-storage-us.iam.gserviceaccount.com
anthropic-efs-review@anthropic-storage-us.iam.gserviceaccount.com
service-123456789012@gs-project-accounts.iam.gserviceaccount.com
```